**Q: Which flag makes Claude Sonnet 5.6 reason after each tool result, before it picks the next tool? Our Claude Sonnet 4.5 agent had to opt in.**

A: No flag is needed. Claude Sonnet 5.6 uses adaptive thinking, and adaptive thinking runs between tool calls automatically. The opt-in that your agent sends is most likely the `interleaved-thinking-2025-05-14` beta header, and Claude Sonnet 5.6 doesn't need it. Remove that header from your Messages API requests as part of the migration. The same cleanup applies to code that starts from Claude Sonnet 4 or Claude Haiku 4.5. With the header gone, an agent that searches, reads the result, and then calls a second tool still gets thinking between those calls on Claude Sonnet 5.6.